Noor has finished the portal configuration for her coaching business's Zoom notifications and now needs to know what her backend should do while it runs.

The partner-built Zoom plugin for Claude (anthropics/knowledge-work-plugins) describes three runtime steps for the REST API + webhooks pattern in its guide "Retrieve Meeting Details and Subscribe to Events". First, she calls `GET /meetings/{meetingId}` to get details such as topic, `join_url` and host:

```javascript
const response = await axios.get(
  `https://api.zoom.us/v2/meetings/${meetingId}`,
  { headers: { 'Authorization': `Bearer ${token}` } }
);
```

Second, she stores the meeting ID so that the backend remembers which meetings to track. Third, her webhook handler, `POST /webhooks/zoom` in the guide's flow, receives Zoom's events. These arrive for all meetings, which is why the stored ID matters: the handler filters by meeting ID and then processes started, ended and participant events.